An MCP server developer who wants only trusted clients to connect is in a common position, according to the Model Context Protocol (MCP) proposal SEP-991, created 2025-07-07. Such a developer can run a protected server, limited to trusted domains or particular clients. A developer who prefers the widest interoperability can run an open server that takes any HTTPS `client_id`. Both policies are possible with Client ID Metadata Documents, which identify each client by the URL of its hosted JSON metadata.